**Reviewing a colleague's Claude Managed Agents code, I found a field called `vault_ids` on the session. What is it doing there?**

That field attaches vaults to the session. A vault is a Managed Agents (beta) resource that stores credentials, which Anthropic then manages on the developer's behalf. It can hold MCP credentials, either OAuth with automatic refresh or static bearer tokens, as well as `environment_variable` credentials that are substituted into outbound requests at egress. Each ID listed in `vault_ids` names one vault to attach to that session. So your colleague has created a vault, stored secrets in it, and passed its ID along. To see what a listed ID points to, call `GET /v1/vaults/{vault_id}` for the vault's details and `GET /v1/vaults/{vault_id}/credentials` for its credentials.